**Asking many cited questions about one manual without resending it**

A support tool that answers dozens of questions about the same PDF product manual does not need to include the file's data in each request. It can upload the manual once and point every cited request at the stored copy:

```python
cited_response = client.messages.create(
    model="claude-opus-5-6",
    max_tokens=1024,
    messages=[
        {
            "role": "user",
            "content": [
                {
                    "type": "document",
                    "source": {"type": "file", "file_id": file_id},
                    "title": "Product manual",
                    "citations": {"enabled": True},
                },
                {"type": "text", "text": "How do I reset the device?"},
            ],
        }
    ],
)
```

In this Anthropic Python SDK call, `file_id` holds the `id` returned by an upload to the Files API.